**Reviewer's Checklist: The Nine Core DPA Terms**

Every Data Processing Agreement (DPA) reviewed with the dpa-review skill, part of the privacy-legal plugin in Anthropic's claude-for-legal repository, is walked clause by clause through nine terms. Each entry gives what the skill looks for and the fight it commonly expects.

- [ ] **Roles.** The controller/processor designation is clear and matches reality. Counterparties may apply a label such as "joint controller" that doesn't fit.
- [ ] **Processing scope.** Processing is limited to documented instructions and defined purposes. Open-ended expanders like "and related purposes" are the warning sign.
- [ ] **Subprocessors.** The current list is disclosed and a change mechanism is defined. The dispute is blanket approval vs. veto vs. notice-only.
- [ ] **Security measures.** An annex references specific controls or standards. The skill calls "appropriate technical and organizational measures" with no annex an empty promise.
- [ ] **Breach notification.** Both the trigger ("discovery" vs "confirmation") and the timeline are defined. "Without undue delay" is vague.
- [ ] **Audit rights.** Method (report vs. on-site), frequency, notice and cost allocation are set. On-site audits on tight notice are the usual conflict.
- [ ] **International transfers.** The DPA identifies the transfer mechanism, supplementary measures and a transfer impact assessment reference. Mechanisms may be outdated or missing.
- [ ] **Deletion/return.** There is a post-termination timeline, certification and a backup carveout. The skill marks "commercially reasonable" deletion as unclear.
- [ ] **Liability.** The review establishes whether liability sits within the cap of the master services agreement (MSA) or is separate, and what the carveouts are. The skill describes uncapped data breach liability as existential.